The Esc key in Claude Code stops `/install-github-app`, the quick setup for the Claude Code GitHub Action, partway through. A change that Claude Code is already writing to the repository gets finished, and no new changes are started. A closing message then lists what has already happened in the repository, for example a branch that was pushed or a secret that was saved.